**Zero values in the cost and latency columns**

The cost and latency columns of a `/claude-api hillclimb` round rest on two fields in the result rows, `usage` and `latency_s`. The claude-api skill treats a `$0.00` cost or a `0.0s` latency as a bug in the runner, the program that executes the eval and records results. Result rows that lack `usage` or `latency_s` get the same verdict. None of these readings counts as a real result for the change being tested.